Keeping an Anthropic API key out of the chat and out of any exported transcript is the single hard rule for key handling, and a key that slips into either should be rotated. Everything else aims at low friction. An `ANTHROPIC_API_KEY` already exported in the shell gets copied silently into `.env`. When none is set, Claude creates `./my-agent/.env` with the Write tool (permissions typically block a `> .env` redirect), applies `chmod 600`, lists it in `.gitignore`, and points the founder to its absolute path for pasting. These are the instructions of launch-your-agent, Anthropic's Claude Code skill for building on Claude Managed Agents.